`scope.workspace_id` is the field on Admin API key objects that holds the ID of the key's workspace in Claude API version `2026-10-21`. It replaces `workspace_id`, which API keys no longer return in that version. The field is filled in for the default workspace as well. A key scoped to the organization has no `scope.workspace_id`.